A math-tutoring app once kept a hand-tuned table of how many tokens the model could spend reasoning on each problem type. Now that the app runs on Claude Sonnet 5.5, its developer is unsure what takes the table's place.

The table belonged to extended thinking, the manual `budget_tokens` mode on earlier Claude models. Claude Sonnet 5.5 uses adaptive thinking, in which the model itself decides how much to think. The developer steers that decision with the effort parameter, which is the control for thinking depth, latency and cost.

Effort is chosen per workload. The tutor could pick one level for quick arithmetic checks and another for multi-step proofs, rather than maintain token counts. If no level is sent, Claude Sonnet 5.5 defaults to `high` on the Claude API. Prompts can also steer adaptive thinking.